**Q: A few of us want to throw tasks at Claude from our Slack channel and all steer the work as it goes. Do we set up a Claude Code project for that?**

Claude Tag is the better fit. When several people give Claude work and steer it together in a Slack channel, look at Claude Tag instead of a project.

A Claude Code project, which is in public beta on Pro, Max, Ultra, Team, and Enterprise plans, has a different shape. It's one ongoing conversation where you tell Claude what needs doing, and Claude starts a thread for each task and coordinates that stream of related work for you.